The Authorization Patterns reference, part of the partner-built Zoom plugin for Claude in anthropics/knowledge-work-plugins, addresses what happens when an application chains several Zoom API calls together. It states that each step in such a chain may require different scopes and permissions. For that reason it provides patterns, meant for the developer's own backend, that validate authorization at each step before the application proceeds to the next one.